`mount_path` is an optional field on the `github_repository` session resource in Claude Managed Agents (beta). It sets the path in the session container where the repository will be cloned. When the field is omitted, the clone goes to `/workspace/<repo-name>`. This TypeScript resource entry overrides that default and places the repo at `/workspace/project`:

```ts
{
  type: 'github_repository',
  url: 'https://github.com/owner/repo',
  authorization_token: process.env.GITHUB_TOKEN,
  mount_path: '/workspace/project',
}
```